**Forum answer: an integration test for a Claude tool under Jest**

> We want a Jest test proving that our stock-check tool works end to end with the Anthropic TypeScript SDK. The repo also holds our React Native app, and Jest runs with `"jsdom"`. Where do we begin?

Begin with the environment. `@anthropic-ai/sdk` supports Jest 28 or greater, but only in the `"node"` environment, and `"jsdom"` is not supported at this time. Keep the SDK out of the mobile app as well, because React Native is currently unsupported.

Credentials come next. Export `ANTHROPIC_API_KEY` wherever the test runs and `new Anthropic()` reads it, since that variable is the default for `apiKey`. If the key is a service account or personal key scoped to the organization, send the workspace ID in the `anthropic-workspace-id` request header too. A per-request option exists for that.

For the test body, build the tool with `betaZodTool`, which takes a name, description, Zod input schema and `run` function, and pass it to the beta tool runner:

```typescript
import { betaZodTool } from "@anthropic-ai/sdk/helpers/beta/zod";
import { z } from "zod";

const client = new Anthropic();
const seen: string[] = [];

const stockTool = betaZodTool({
  name: "check_stock",
  inputSchema: z.object({ sku: z.string() }),
  description: "Report how many units of a product are in stock",
  run: (input) => {
    seen.push(input.sku);
    return `${input.sku}: 4 units`;
  }
});

const finalMessage = await client.beta.messages.toolRunner({
  model: "claude-opus-5-6",
  max_tokens: 1000,
  messages: [{ role: "user", content: "Is SKU A12 in stock?" }],
  tools: [stockTool]
});
```

You write no dispatch code. The runner feeds the model's generated input to the right tool and returns that tool's string to the model. Assert on `seen` to learn what `run` received, and inspect `finalMessage.content` for the closing reply. Tools described by JSON Schema work with the runner too.